An automated offboarding job at a kayak-tour operator removes departing guides from the company's Claude Console organization. It authenticates with an access token from a federation rule, and the token has the `org:admin` scope. The job fails on the day the departing person happens to be an admin.

The Admin API handles managing admins as a narrower permission. The term covers inviting an admin, giving a member the admin role, and changing or removing an admin. Only some credentials may do these things, so the `org:admin` scope alone does not settle it, and a federation rule's token cannot manage admins at all.

For this removal, an existing admin can sign in with the `ant` CLI and send `DELETE /v1/organizations/users/{user_id}` with the resulting access token. If IP allowlisting is on, the request has to come from an address on the list.